# Decision Guide: Which Claude Data Control Fits a Legal Deployment?

Anthropic offers several controls for legal teams using Claude, and each one answers a different question. The options below reflect June 2026.

| What you want to decide | Option | Condition or limit |
|---|---|---|
| How long data is kept across a Claude Enterprise organization | Organization-wide retention period | Set by Primary Owners and Owners |
| How long Claude API data is kept | Standard 30-day retention or Zero Data Retention (ZDR) | ZDR exists only on eligible endpoints and models |
| Who holds the encryption keys for the retention store | Customer-managed encryption | Qualifying customers only |
| Where data resides | AWS Bedrock or Google Cloud Vertex AI | Safety monitoring is not switched off by this choice alone |

**If your team works on the Enterprise plan,** start with the retention period. One setting applies to the whole organization.

**If you build on the API,** check the endpoint and the model before planning on ZDR. For Anthropic's most capable models, where safety monitoring requires it, prompts and outputs are held for 30 days in a governed store and then deleted automatically. The serving path for those models is stateless.

**If key custody is the question,** consider customer-managed encryption. The keys for the retention store sit in your own key management system (KMS). This governs who keeps the keys and does not control Anthropic's narrow safety review of flagged content.

**If your organization's policy is that data stay in its own cloud environment,** look at the in-tenancy options, meaning Claude accessed through AWS Bedrock or Google Cloud Vertex AI. The move changes two things: the location of your data and the party you contract with.

Your own counsel should judge whether any of these configurations satisfies your obligations.